A supplement brand wants a cold, metallic landing page, and the designer already knows the look. The drafts from Claude Opus 4.8 arrive in its default style of warm cream with serif headlines.

Specifying a concrete alternative overrides that default reliably, since Claude Opus 4.8 follows explicit specs precisely. A spec can cover visual direction, palette, typography, corner radius, spacing, section structure and hover behavior. An abridged one:

```text
Cold monochrome atmosphere: pale silver-gray deepening into blue-gray and near-black.
Square, angular sans-serif with wider letter spacing than usual.
Use 4px corner radius consistently across cards, buttons, inputs, and media frames.
Margins should feel generous.
Structure: hero, benefit grid, ingredients section, cta.
Flat buttons with subtle hover changes using transition: all 160ms ease out.
Color palette should stay within this range:
#E9ECEC, #C9D2D4, #8C9A9E, #44545B, #11171B.
```

Each line settles a design choice that the earlier prompt had left open.